**How do I get transcripts my team can actually read into our own bucket? Do we need a second bucket for that?**

One bucket can serve both purposes. In Enterprise Frontier Safeguards (beta), Transcripts and Safety Cases aren't sealed, so your team can read them. The Claude Console setting **Safety Case and Transcript storage** picks their bucket, and where it appears you can choose the bucket already used for Sealed Safety Data. The Admin API equivalent is `inference_data_privacy.transcripts_storage`. Set it to type `external` with the same External Storage ID (Anthropic's record of your bucket) in the same request as the attach. In Python:

```python
client = anthropic.Anthropic()
bucket = {
    "type": "external",
    "external_storage_id": "estrg_01SDCCSbTxrXDpWc1phhtcfK",
}

client.beta.organization.workspaces.update(
    "wrkspc_01AbCdEfGhJkLmNpQrStUvWx",
    inference_data_privacy={
        "safeguards_storage": bucket,
        "transcripts_storage": bucket,
        "human_review": {"type": "disabled"},
    },
    betas=["efs-2026-10-01"],
)
```